Square 1400x1400 product photos are the norm in a jewelry catalog tool, which asks a Claude model older than Claude 4.7 to locate each gemstone. The markers land off target, although the developer checked that no side is especially long.

Every Claude model other than Claude 4.7 and later uses the standard image tier. It has two limits: a long edge of at most 1568 px and at most 1568 visual tokens per image. The two numbers are equal but measure different things. Visual tokens are counted as `ceil(width / 28) * ceil(height / 28)`, so a 1400x1400 photo costs 50 × 50 = 2500. It passes the edge limit, fails the token limit and is downscaled to 1092x1092. The gemstone coordinates refer to that smaller image, so the tool must either send 1092x1092 photos or scale the results back.